The Microsoft 365 connector is an integration hosted by Anthropic that gives Claude access to four Microsoft 365 services: Outlook, SharePoint, OneDrive and Teams. It works through user-delegated permissions, meaning that Claude acts with the access of the person who connected. Every Claude plan includes it: Free, Pro, Max, Ultra, Team and Enterprise. Anthropic has completed Microsoft's publisher verification process for the connector's applications, which associates them with Anthropic's verified Microsoft Partner Network account and confirms its organizational identity.